"The AI Investment Firm", a guide from Anthropic, describes three ways that quantitative researchers work with Claude Code. They use it against their firm's internal libraries and backtesters, the tools that test ideas on historical data. They hand it papers to replicate. Increasingly, the guide says, they also run fleets of agents that generate, implement, and score signals.